**Something I don't get about Claude Enterprise MCP tunnels: why is a mistyped domain a multi-step repair instead of a one-line config change?**

The setup component saves the tunnel domain and the tunnel ID the first time it runs, and it has no way to check the domain, so a bad value can end up stored. Repairing it means following the correction procedure in order: edit the wrong value without deploying it, get credentials for the correct tunnel where they're needed, deploy the correct value, and then test the tunnel with a tool call. The same procedure covers a wrong ID. For a research preview tunnel in claude.ai, it applies only on release 3.0.0 or later.